**`/phone/group_call_pickup` (Zoom Phone API)**

`/phone/group_call_pickup` is the Zoom Phone API path for group call pickup objects, shortened to GCP in the operation IDs. In the Phone reference of the partner-built Zoom plugin for Claude, the collection path lists and adds objects, and the path with `groupId` gets, updates or deletes. Among these five IDs, only `GetGCP` starts with a capital letter.

```
GET    /phone/group_call_pickup            listGCP
POST   /phone/group_call_pickup            addGCP
GET    /phone/group_call_pickup/{groupId}  GetGCP
PATCH  /phone/group_call_pickup/{groupId}  updateGCP
DELETE /phone/group_call_pickup/{groupId}  deleteGCP
```